**`!fork` in Claude Tag**

`!fork` is the Claude Tag command for continuing one existing Slack discussion in a new thread. It serves a different need from fan-out, where you give Claude a list of independent tasks and ask it to open one thread per task. Choose `!fork` when there is a single conversation to carry on elsewhere, and ask for a thread per task when there are several separate jobs to run.